**Besides unpushed code, what from my laptop setup won't work in a Claude Code cloud session?**

A cloud session runs in a cloud VM from a fresh clone of your repository, so check for three gaps:

- MCP servers you added at local or user scope. Those are saved in `~/.claude.json` on your machine.
- Interactive sign-ins such as AWS SSO, whose browser-based login can't run in a cloud session.
- Services the VM isn't allowed to call, since network access is limited by default.

Where the missing piece is code or configuration, push your commits and commit your own configuration to the repo. For an interactive sign-in, use Remote Control, which keeps Claude on your machine, and leave the computer on.